The Claude Code extension for VS Code adds a chat panel to the editor. That panel sits next to the files you are working on, so a conversation with Claude and an open file can be on screen together. You type to Claude in the prompt box at the bottom of the panel. The extension requires VS Code 1.94.0 or later.